The `assertion` group under `inference.credentials` configures the first step of the `oauth_exchange` supplier, which gives a self-hosted Claude Managed Agents server short-lived model gateway tokens. The server calls the HTTP callback at `assertion.url` (`CMA_INFERENCE__CREDENTIALS__ASSERTION__URL`) and gets back a signed assertion. That URL and `assertion.auth.type` are both required. The sibling `exchange` group is optional as a whole. This configuration leaves it out, so the gateway receives what the callback returns:

```yaml
inference:
  provider: gateway
  credentials:
    supplier: oauth_exchange
    assertion:
      url: "https://assertions.example.com/sign"
      auth:
        type: bearer_file
        token_file: /run/secrets/callback-token
```